# Code review: a setup script that makes Claude Code cloud sessions time out

A team reports that new Claude Code cloud sessions stall on the setup script step, and some fail with a generic container error before the script finishes. The setup script of their cloud environment runs after the repository is cloned. The helper script names below belong to their project.

```bash
./scripts/install-frontend.sh || { sleep 120; ./scripts/install-frontend.sh; }
./scripts/install-backend.sh
./scripts/download-model-weights.sh
./scripts/install-optional-linter.sh
```

**Diagnosis.** Building the environment cache has a time budget of roughly five minutes, and these symptoms suggest the script is likely exceeding it. The goal is a script that reliably finishes in under five minutes.

**Lines 1 and 2.** Both sync full dependency trees, and they run one after another. Heavy steps like these, along with large Docker image pulls and model weight downloads, often push the total over the limit. The two installs are independent, so run them in parallel with `&` and finish with `wait`.

**The `sleep 120`.** Remove it. A stalled retry loop counts against the budget.

**Line 3.** Move the largest download into a SessionStart hook that launches it in the background, so the session becomes usable while the download finishes.

**Line 4.** The linter isn't critical. Appending `|| true` keeps it from failing the script.

**Revised script:**

```bash
set -x
./scripts/install-frontend.sh &
./scripts/install-backend.sh &
wait
./scripts/install-optional-linter.sh || true
```

The `set -x` line at the top shows which command failed if the script exits with an error later.